**`status` of an Amazon Bedrock session**

`status` gives the current status of a Managed Agents session (beta) on Amazon Bedrock. It is a string on the session object and takes one of four values: `"rescheduling"`, `"running"`, `"idle"` or `"terminated"`. In Anthropic's example response to Create Session (`POST /anthropic/v1/sessions`), the newly created session has this value:

```json
"status": "idle"
```